An operations developer at an online bookstore needs the IDs of the shop's agents for a maintenance script. Her current approach is a fragile regular expression that digs IDs out of JSON and then strips the quotation marks.

The `ant` CLI for Claude Platform is designed to compose with standard shell tooling, so that parsing step can go. On a list endpoint, `--transform id` selects the ID field and `--raw-output` prints it without quotes. Together they emit one bare ID on each line:

```bash
ant beta:agents list --transform id --raw-output | head -1
```

Here `ant beta:agents list` lists Claude Managed Agents agents, and `head -1` keeps the first ID. Line-oriented tools apply directly to this output, so she can also pipe the IDs into `xargs` to feed them to another command.